A payroll manager is told that one of his approval steps failed testing. His first reply, "we'll be more careful," comes back from internal audit as incomplete, and he asks what a proper response contains.

Five elements make up remediation for each identified deficiency in the audit-support skill, part of Anthropic's finance plugin for SOX 404 support. Root cause analysis explains why the control failed: a design gap, execution failure, staffing, training or a system issue. The remediation plan names specific actions, such as redesign, additional training, a system enhancement or an added review. The timeline gives a target date for completion. The owner is the person responsible for implementing the fix. Validation states how and when the remediated control will be re-tested to confirm effectiveness.

His first reply supplied none of these, so he rewrites it with a cause, actions, date, named owner and re-test.